When handling a code exchange response in Linked billing (Claude Platform OAuth, beta), look at which scope the customer approved before treating the returned token as theirs. If the approval was for the deprecated `org:billing_attribution` and nothing else, the customer gets no token of their own, and the `access_token` in the response shouldn't be used as if it were one. The one way left to bill that customer is as the app's operator service account.